An infrastructure engineer at a freight company holds admin keys for two subsidiaries and worries about pointing a Slack configuration at the wrong one. She is setting up the Anthropic Terraform provider to manage Claude Tag, Claude's Slack presence, through the beta Claude Tag API for Claude Enterprise organizations.

The provider block takes the Claude Enterprise organization's ID in `organization_id`. To find it, she makes that organization active in claude.ai and opens **Settings > Account**, where it appears as **Organization ID**.

The provider also needs an Enterprise Admin API key for that same organization. Her worry about mixed-up keys is covered by the organization pin, a check that stops the provider if the key belongs to a different organization.